**Troubleshooting: The Follow-up Request After a Claude Tool Call**

In tool use with the Claude API, Claude asks for a function call with a tool use block, the application runs the function, and a follow-up request returns the output in a tool result block. When the request is complete, Claude answers with a regular text message that incorporates the tool's output. If that final answer is missing or wrong, inspect the follow-up request for these three mistakes.

**The request contains only the tool result.** A result cannot be sent alone. The follow-up must include the complete conversation history plus the new result. For a current-time tool, that means the user's question ("What's the current time?"), then Claude's tool use block, then the tool result block. Print the message list and confirm that Claude's tool use block was saved into it, not just read and discarded.

**The tool schema was dropped.** The schema is the definition of the tool sent to Claude. Leaving it out looks harmless because Claude probably has no further calls to make. It still belongs in the request, since the history now refers to the tool and Claude needs the schema to understand those references.

**Results carry the wrong IDs.** When one response holds several tool use blocks, each has a unique ID, and every result must carry the matching one in `tool_use_id`. If `ab3` requested 10 + 10 and `po9` requested 30 + 30, the result 20 goes with `ab3` and 60 goes with `po9`. Returning `po9` before `ab3` is not the fault, because Claude matches by ID regardless of order. Look for swapped or reused IDs instead.